Reversia's glossary system is the core of its Shopify translation product. A glossary here is a set of rules that each merchant defines for how its content should be translated. At translation time, Reversia injects those rules directly into Claude's prompt context, the text the model reads along with the content to translate. The system does not rely on simple find-and-replace word matching. Claude Sonnet 4.6 was Reversia's primary translation model at the time of Anthropic's case study.